What should healthy look like? A greenhouse grower's developer has a Kubernetes install and a Docker Compose install that connect Claude to irrigation sensors, and no list of what to expect from either.

The connection check for a Claude Enterprise MCP tunnel supplies one. On Helm:

```bash
kubectl -n mcp-tunnel get pods -l app.kubernetes.io/component=gateway
kubectl -n mcp-tunnel logs -l app.kubernetes.io/component=gateway -c tunnel-client --prefix --tail=-1 |
  grep -E "relay authenticated|at capacity"
```

Passing takes three signs: `2/2` under `READY` for each pod, your route names in the `relay authenticated` lines, and no `at capacity` line. Docker Compose has only the two log signs, checked from the install's deployment directory:

```bash
docker compose logs tunnel-client | grep -E "relay authenticated|at capacity"
```

`relay authenticated` shows that Anthropic accepted the connect token. These lines don't prove a current connection or a correct domain and certificate, so test with a tool call once the server has a connector.